**Changing when Claude moves on from a slow call**

Ingrid, a machine-learning engineer, has tool calls that take about three minutes. She wants Claude Code to wait for each answer, but Claude moves on after two minutes.

Claude Code automatically moves long MCP (Model Context Protocol) tool calls in the main conversation to background tasks. `CLAUDE_CODE_MCP_AUTO_BACKGROUND_MS` sets that threshold in milliseconds. For five minutes:

```bash
CLAUDE_CODE_MCP_AUTO_BACKGROUND_MS=300000 claude
```

Setting the variable to `0` turns automatic backgrounding off. If someone lowers the threshold, calls from code in Code Mode still wait up to ten minutes.

A broader switch exists too. Setting `CLAUDE_CODE_DISABLE_BACKGROUND_TASKS` to `1` turns off MCP call backgrounding along with background commands. Ingrid still wants background commands, so the first variable suits her.